**I assumed `meeting:read` would let my Zoom app see everybody's meetings in the company account. Is that right?**

No. The OAuth scopes reference in the Zoom plugin, a partner-built Claude plugin in the anthropics/knowledge-work-plugins repository, says that different Zoom OAuth types have different scopes available. A scope is a permission that an app requests during OAuth authorization.

User OAuth scopes have no suffix, and `meeting:read` is one of them. They reach only the data of the authenticated user, so your app would see that one person's meeting details. To cover everyone, you need Admin OAuth, whose scopes end in `:admin`. With `meeting:read:admin`, the app can access data for all users in the account.